A researcher who describes her work to Claude in one chat may find that Claude already knows some of those details when she opens a later chat. Claude took notes on what she said and carried them forward into the new conversation. The feature behind this is called memory, meaning context that lasts across separate chats. It works this way only if memory is turned on for her.